The comps-analysis skill in the market-researcher plugin of Anthropic's financial-services GitHub repository gives metric lists for Financial Services and Retail/E-commerce comparisons. For Financial Services, ROE (return on equity), ROA (return on assets), Efficiency Ratio and P/E are must-haves, Net Interest Margin and Loan Loss Reserves are optional, and Gross Margin and EBITDA are skipped as not meaningful for banks. For Retail/E-commerce, Revenue Growth, Gross Margin and Inventory Turnover are must-haves, Same-Store Sales and Customer Acquisition Cost are optional, and heavy R&D or CapEx metrics are skipped.